**How to inspect tool permission policies with `anthropic_beta_agent`**

The Anthropic Terraform provider, which is in public beta, can read a Claude Managed Agents agent and expose the permission policies of its custom tools and MCP toolsets. This configuration retrieves an agent and outputs its `tools` list:

```hcl
terraform {
  required_providers {
    anthropic = {
      source = "anthropics/anthropic"
    }
  }
}

variable "agent_id" {
  type = string
}

data "anthropic_beta_agent" "example" {
  agent_id = var.agent_id
}

output "tools" {
  value = data.anthropic_beta_agent.example.tools
}
```

1. For a custom tool, look at `tools.custom.permission_policy`. If the attribute is absent, read it as `always_allow`: the policy can be missing when none was set, and that is what a missing policy means.

2. For an MCP toolset, start with `tools.mcp_toolset.default_config`. It holds the resolved default configuration for all tools from an MCP server. Its Boolean `enabled` and its `permission_policy`, the permission policy for tool execution, are both read-only.

3. Next, go through the list `tools.mcp_toolset.configs`. Each item adds a `name` String to the same pair, so it shows `name`, `enabled` and `permission_policy`, all read-only.

4. Read each policy the same way. In all three locations, `permission_policy` offers three read-only nested attributes: `always_allow`, `always_ask` and `auto`. None of the three has fields listed in its nested schema, so there is nothing further to read beneath them.

The optional `version` argument selects an agent version and must be at least 1. The configuration above omits it, so the data source returns the most recent version.